Seconds after you add a range to a Claude organization's IP allowlist, the beta Admin API's allowlist endpoints already follow the change, while your other traffic may not yet. For that reason, a working call to those endpoints is the wrong test before a network move. Give the addition roughly 15 minutes and check your apps and traffic from the new range. Shift the traffic next. The old range is deleted last, from an address that remains listed, so both ranges overlap for the whole move to the new range.